A model can be enabled for a member in Claude Enterprise model access settings and still be absent from the Claude Code CLI or IDE. The reverse also occurs: the organization's managed Claude Code configuration lists a model, yet model access has it disabled, so the member doesn't see it. When an organization uses both mechanisms, a model has to pass both to be offered. The second check is the `availableModels` setting in `managed-settings.json`.